**Why refreshes of working customer tokens suddenly fail**

When all refreshes of previously working customer OAuth tokens start failing at `auth.claude.com`, one cause in Linked billing (Claude Platform OAuth, beta) is that someone replaced or archived the app's operator service account, the account that bills linked customers. Those working tokens get `unauthorized_client`. Tokens that had already expired or been revoked behave differently: they get `invalid_grant` if the account was changed, and may get `invalid_grant` or `unauthorized_client` if it was archived.